**Kubernetes shop. What's the install route for the Claude Enterprise MCP tunnel containers?**

Use Helm. On Kubernetes, you deploy the tunnel stack with Helm and finish by testing a tool call. The stack is a few containers from Anthropic's published images that let claude.ai members use a private Model Context Protocol (MCP) server, typically `tunnel-client`, `mcp-proxy` and `setup`. Your organization needs the Enterprise plan and tunnel access from Anthropic first. An Owner creates the tunnel and its tokens under **Organization settings > Tunnels**, your infrastructure team uses those tokens to run the stack in the cluster, and the Owner adds a connector under **Organization settings > Connectors**. Run the tool call from Claude, because only Claude can send requests to the tunnel domain.